A research assistant for market analysts runs on Claude Opus 5.5 and returns earlier thinking blocks with each request. Its developer plans to swap the system prompt right after the conversation is automatically compacted, assuming that a freshly shortened history makes the edit safe.

Anthropic's testing says otherwise. On Claude Opus 5.5 and Claude Fable 5.2, requests that edited the system prompt or `tools` while sending earlier thinking blocks back were answered with a 400 error. The error appeared even when the edit came on the first request after a compaction at a token threshold.

This error is tied to the prefix check that some Claude models run. The assistant should keep its system prompt and `tools` fixed and send new instructions or tool changes in `messages`, where its platform supports it. Changing tools in a message is a beta feature.